**`organization_role` in `anthropic_service_accounts`**

`organization_role` is a read-only String attribute on each entry of `items` in the `anthropic_service_accounts` data source of the Anthropic Terraform provider. It reports the service account's org-level role, meaning the role that the account holds at the level of the organization. The available values are "admin" and "developer", and no others are listed in the schema.